If Claude Code is configured for Google Cloud's Agent Platform and stops with `Could not load the default credentials`, the Google Cloud CLI likely isn't authenticated in the shell you're using. Two things need attention, in order. First, verify that the shell has values for the environment variables `CLOUD_ML_REGION` and `ANTHROPIC_VERTEX_PROJECT_ID`. Second, establish application default credentials, which is done with the command `gcloud auth application-default login`.